**Questions from a new admin at a company that serves Claude to customers**

These answers concern Enterprise Frontier Safeguards (EFS) on Claude Platform. EFS is in beta.

*Is EFS organization setup something I'll have to redo regularly?*
No. For a company that serves Claude to its customers, it is a one-time job. Its three pieces are the terms, the bucket, and the workspaces.

*What is the "internal organization" that my predecessor linked?*
It is a separate organization for your own staff's use of Claude, apart from the one that carries your customers' traffic. It can get EFS under the same terms. The link between the two can't be undone.

*Who can make changes in the Verification Portal now?*
Once organizations are linked, only a person who is an admin of all of them can make changes there.

*EFS refused a change, and a control I expected isn't showing. Where do I look?*
Go to the EFS troubleshooting guide for platforms. Refused changes and missing controls are two of its three topics. The third is error codes, so it is also the place to look up a code that appears.

*Is there a setting I should leave alone in the internal organization?*
Leave HIPAA readiness off. Turning it on is irreversible, and an organization with it on can't get EFS.

*We use US-only inference. Does that need attention?*
Yes, if the internal organization was created in the portal. Check that every one of its workspaces has the setting before any requests go out.